**`availableModels` and the Sonnet 4.5 retirement**

`availableModels` is Claude Code's model allowlist, and it needs an edit in one case tied to the retirement of Sonnet 4.5. The case applies before Claude Code v2.1.332 on Google Cloud's Agent Platform or Microsoft Foundry, where the `sonnet` alias resolves to the retired Sonnet 4.5. If an enforced `availableModels` list has `sonnet` and no Opus, put the newer model's ID in the list in place of `sonnet`.